# What the rows of Get Plugin Usage represent

Get Plugin Usage is the Claude API endpoint that tells an organization how much its members install and invoke plugins. A request to `GET /v1/organizations/analytics/plugins` returns per-plugin install and invocation figures for a given day, sorted by plugin name and split into pages. The figures span three surfaces: Claude Code, Cowork, and Chat and Cowork unified, which means Cowork's features inside claude.ai chat. The API key must carry the `read:analytics` scope.

Two values of `plugin_name` need separate treatment.

**`third-party`** is an aggregate bucket. When the client that reports plugin activity does not supply a plugin name, the activity lands here, whichever surface it came from. An organization's own plugin can therefore have a named row and also contribute to `third-party`.

**`anthropic-skills`** is usually not something that members installed. The Claude desktop app adds skills to some of the Cowork and Claude Code sessions it runs, for instance Anthropic's built-in skills and the skills enabled on a member's account. Use of those added skills is gathered under this name.

Some activity has no row at all. Skill use that was recorded without any plugin is missing from every `/plugins` row. The `third-party` bucket does not pick it up, because that bucket exists for plugins whose name was not provided. Outside the desktop app's sessions, the missing activity can include skills enabled on a member's account. An administrator who wants to track skill use should query the `/skills` analytics endpoint instead.